The Operations plugin is optional when preparing a vendor negotiation in Claude Cowork. It supplies `/vendor-review`, a skill already structured to diff two contract versions into a redline table and turn usage and comparables into leverage. If an admin manages plugins and Operations is not available yet, the user skips the plugin step. The prompt that asks Cowork for the redline table and the one-page negotiation brief works without it.